**Look up, filter, look up again: paying for steps nobody reads**

Consider a task on the Claude API in which one tool call feeds the next and only the last, filtered output is useful. Passing every step through the context bills input tokens for material with no further value. Running the calls from code avoids this, since just the filtered result reaches Claude. The approach applies when the intermediate results are unimportant, and its documentation reports a higher score with 24% fewer input tokens on agentic search benchmarks. The feature is programmatic tool calling.